**Q: How do I check what one specific person can do in Claude Enterprise?**

Look at the roles on the groups that person belongs to. Claude Enterprise uses role-based access control (RBAC), which has three parts: members are your people, groups are named sets of members, and roles are sets of permissions attached to a group. Access is set by role, not member by member. A member on a custom role gets what the roles on their groups grant, so reviewing those roles tells you what they can do. Keep in mind that editing a role to fix one person's access changes it for every member of that group at once.